Before promising a feature to her finance team, a developer at a logistics company checks whether it is available. She maintains an internal tool that splits Claude spending among warehouses, and she wants it to include labeled chats and coding sessions along with claude.ai projects.

The feature she needs is a Usage and Cost Analytics API report that includes chat and session tags, which are labels that members put on chats, Claude Code sessions and Cowork sessions outside a project. Two conditions apply. First, these reports are in beta, and the beta header is `analytics-usage-cost-2026-08-24`. Second, they are open to eligible Claude Enterprise organizations, so she should confirm that her company has access before planning around them. In the Python SDK, the cost report sits in the beta namespace, at `client.beta.organization.analytics.cost.list`.